Seats at a concert-ticketing startup are held by a function that its agent can request. The developer assumes that a request always appears before any answer to it, so the Rust loop holds seats for each permitted request as it arrives.

Claude Managed Agents (beta) does not promise that order. A `UserCustomToolResult` event can reach the client before the `AgentCustomToolUse` event it answers, and a call that already has a result must not be run. Record each `custom_tool_use_id` in a `HashSet`, drop it from the map of calls approved earlier, and place a guarded arm ahead of the normal custom tool arm:

```rust
use anthropic::types::beta::sessions::events::BetaManagedAgentsStreamSessionEvents as Event;

let mut closed = std::collections::HashSet::new();

while let Some(event) = stream.try_next().await? {
    match event {
        Event::AgentCustomToolUse(call) if closed.contains(&call.id) => {}
        Event::AgentCustomToolUse(call) => { /* handle by evaluated_permission */ }
        Event::UserCustomToolResult(result) => {
            approved.remove(&result.custom_tool_use_id);
            closed.insert(result.custom_tool_use_id);
        }
        _ => {}
    }
}
```

`approved` is a `HashMap` of allowed calls keyed by `call.id`.